**Q: How do I get less thinking out of Claude Opus 5.5? Disabling it errors, and so does a small budget.**

Leave `thinking` out and reduce `output_config.effort`:

```json
"output_config": {"effort": "low"}
```

Claude Opus 5.5 rejects both things you tried, whatever the effort level. `thinking: {type: "disabled"}` gets a 400 that begins `"thinking.type.disabled" is not supported for this model.`, and `{type: "enabled", budget_tokens: N}` gets the equivalent error naming `"thinking.type.enabled"`.

Claude Opus 5.6 and Claude Sonnet 5.6 return those same 400s, on Amazon Bedrock as well. Those two models also return a 400 for `thinking: {type: "between_tools"}`, the setting that turns thinking off on Claude Sonnet 5.5, so it is no workaround for them.